A graduate student in hydrology, Tomás, runs his data-cleaning scripts from the terminal inside his editor and keeps a dozen files open at once. He wonders what he can ask his coding assistant about that workspace without describing all of it by hand.

According to a Claude changelog entry dated December 13, 2026, the Claude extension for VS Code now takes questions on two things. One is the recent commands he ran in the integrated terminal, together with their output. The other is which files he has open in tabs. Tomás could ask about a script he just ran, or about the files currently in his tabs.

He should check his setup first. The capability is unavailable in some configurations, among them third-party providers and setups where telemetry is turned off.